**Refactoring recipe: slimming a Claude API agent that loads everything upfront**

*Starting point.* A marketing assistant sends every tool schema and every playbook with each request. It has tools for ads, email, analytics and asset management, plus long instructions for campaign briefs, A/B test reports and launch recaps. A typical request uses a few tools and one playbook.

The fixed context is the material present in every request regardless of the task. Two Claude features keep it small by loading detail on demand, one for tool schemas and one for instructions.

**Step 1: Sort the fixed context into two piles.** Tool schemas go in one pile, task-specific instructions in the other.

**Step 2: Put the tools behind tool search.** Tool search fits when many tools are available but only a few are relevant per request. Claude searches the tool set and loads only the relevant schemas, so the rest never occupy context upfront.

**Step 3: Turn each playbook into a skill.** A skill is a folder containing a `SKILL.md`:

```
campaign-brief/SKILL.md
ab-test-report/SKILL.md
launch-recap/SKILL.md
```

Only each skill's description sits in context by default. Claude reads the full file when the task calls for it, so a request for a launch recap brings in that one playbook.

**Step 4: Resist hand-rolled tool swapping.** A tempting shortcut is to have the harness add and remove tools as the conversation changes topic. Doing that mid-session invalidates the prompt cache. Tool search avoids the problem because it appends tool definitions instead of swapping them, which preserves the existing cached prefix.

*Result.* New tools and new playbooks can be added to the assistant while the fixed context stays small.